**Q: My generated `build.gradle.kts` looks nothing like what I expected. Which plugins and main class does the Kotlin MCP weather server use, and how do I check that my setup is OK?**

The Kotlin Model Context Protocol (MCP) weather server tutorial has you replace the generated contents of `build.gradle.kts`. The replacement applies four plugins and sets `MainKt` as the main class:

```kotlin
plugins {
    kotlin("jvm") version "2.3.20"
    kotlin("plugin.serialization") version "2.3.20"
    id("com.gradleup.shadow") version "8.3.9"
    application
}

application {
    mainClass.set("MainKt")
}
```

Both Kotlin plugins are at 2.3.20, and the Shadow plugin is at 8.3.9. The same file also declares the `mavenCentral()` repository and the dependencies. With all of that in place, verify the setup by running:

```bash
./gradlew build
```